**Setters on `BatchCreateRequestParams::builder()`: `model`, `messages`, `max_tokens`**

`BatchCreateRequestParams::builder()` starts the parameters for one request in Claude's Message Batches API when using the Anthropic Rust SDK. `.model(...)` picks the model, `.messages(...)` supplies the conversation, `.max_tokens(...)` sets the token limit, and `.build()` finishes the value.

```rust
let params = BatchCreateRequestParams::builder()
    .model("claude-opus-5-6")
    .messages([MessageParam::user(prompt)])
    .max_tokens(16000)
    .build();
```

A batched request takes this type and not `MessageCreateParams`.